A platform engineer, Sofia, supports two groups who use Claude Code: some work in unprivileged Docker containers on Linux, and others use Macs behind an intercepting proxy. Each group needs one sandbox relaxation, and she wants to know where to put it.

The two Claude Code settings are `sandbox.enableWeakerNestedSandbox`, for the Linux sandbox in such containers (Linux and WSL2 only), and `sandbox.enableWeakerNetworkIsolation`, which lets macOS commands reach the system TLS trust service. Both can go in any settings file: `~/.claude/settings.json`, `.claude/settings.json`, `.claude/settings.local.json`, or managed settings. Project and local settings are subject to limits. Each key sits directly inside the `sandbox` object:

```json
{
  "sandbox": {
    "enabled": true,
    "enableWeakerNestedSandbox": true
  }
}
```

The macOS group writes `"enableWeakerNetworkIsolation": true` in the same position. Both default to `false`, and both reduce security when on.